**Outcomes in Claude Managed Agents**

An ordinary Claude Managed Agents session is a conversation: the client sends messages and the agent responds. An *outcome* changes the session into a unit of work with a finish line. The developer states what "done" looks like, and the harness drives a loop of iterating, grading and revising. That loop has three exits: the artifact meets the rubric, the run hits `max_iterations`, or the work is interrupted.

The agent doing the work does not score itself. A separate *grader*, which has its own independent context window, evaluates every iteration against the rubric. It reports gaps criterion by criterion, and those gaps are fed back to the agent so that the next revision can target them.

Because scoring happens per criterion, the rubric has a particular form. It is Markdown containing explicit criteria that can each be graded independently, and it is a required field of the `user.define_outcome` event that starts the outcome. Two shapes are accepted:

- inline text: `{"type": "text", "content": ...}`
- an uploaded file: `{"type": "file", "file_id": ...}`

The file form suits a rubric that many sessions share. One call to `client.files.upload(...)` stores it, and later sessions refer to it by file ID.

The number of passes is bounded by `max_iterations`, an optional integer on the same event. Leaving it out gives 3 iterations, and the highest value allowed is 20.

Managed Agents sessions are a beta feature. The SDK attaches the `managed-agents-2026-04-01` beta header to every `client.beta.sessions.*` call by itself, and outcomes need no header beyond that one.